Two requests are needed to get an answer when the Claude Messages API stops after summarizing older context. The first enables the stop, the paused response joins the history as an assistant turn, and the second repeats the beta header and the `compact_20260112` edit. In Python with threshold compaction (beta), the switch is `pause_after_compaction`. Two gaps remain in this minimal version: a blocked summary returns `refusal` and skips the branch, and a pause without a summary requires keeping the original messages.

```python
client = anthropic.Anthropic()
messages = [{"role": "user", "content": "Refactor this project"}]

def send(edit):
    return client.beta.messages.create(
        betas=["compact-2026-01-12"],
        model="claude-opus-5-6",
        max_tokens=16000,
        messages=messages,
        context_management={"edits": [edit]},
    )

response = send({"type": "compact_20260112", "pause_after_compaction": True})
if response.stop_reason == "compaction":
    messages.append({"role": "assistant", "content": response.content})
    response = send({"type": "compact_20260112"})
```